**True or false: five claims about Claude workspace access**

A workspace is a division of an organization on Claude Platform. IAM means a cloud provider's identity and access management.

**1. A Workspace Admin role is what lets a member create a key scoped to the organization.**
False. The organization role settles that, and it also settles whether the member can create service account keys or keys for the default workspace.

**2. On Claude Platform on AWS, a request selects its workspace with a header.**
True. The header is `anthropic-workspace-id`. IAM policies that name the workspace's Amazon Resource Name (ARN) then grant or deny access to that workspace.

**3. With one workspace per customer on Claude Platform on AWS, ARN policies confine a principal everywhere, including the Claude Console.**
False. The policies can hold each IAM principal to a single customer's workspace, but a Console session covers the whole organization, and some Console pages bypass IAM checks.

**4. With one workspace per customer on Claude Models on Google Cloud (Anthropic managed), IAM stops a request that carries another customer's workspace ID from the same project.**
False. Roles are granted on the project and cover all of its workspaces, so customers stay separated only when the application sends the right workspace ID.

**5. An organization billing member can be dropped from one workspace while keeping the billing role.**
False. Billing members, like organization admins, can't be removed from workspaces while they hold that organization role.